**The workspace check on a fallback credit token**

`does not belong to this workspace` is the ending of the error that Claude Platform returns when a fallback credit retry originates in a workspace other than the one that was refused. In full, the 400 `invalid_request_error` says:

```text
fallback_credit_token: does not belong to this workspace
```

Fallback credit is in beta under the header `fallback-credit-2026-07-01`, and its token is issued with a refusal for use on a retry to another model. The fix is about the sender: submit the retry from the workspace that received the refusal.